# Welcome Letter: What to Know Before Your First Claude API Request in Go

Dear new teammate,

Our services call the Claude API through the Anthropic Go SDK. Before you fill in a request struct, learn how the SDK decides which fields reach the request body or query. It follows the `omitzero` rules that `encoding/json` gained in Go 1.24, and every field lands in one of three groups.

Required primitives such as `int64` and `string`, plus required `time.Time`, carry `api:"required"` with no `omitzero`, so they are always transmitted, zero or not. Most optional primitives have the type `param.Opt[T]` and travel only after you set them. Maps, slices, string enums and structs other than `time.Time` are tagged `omitzero` and disappear when zero, even if the API requires them.

The syntax follows the groups. Required properties take plain values and `param.Opt[T]` properties take constructors, as these placeholder types show:

```go
p := anthropic.ExampleParams{
	ID:   "id_xxx",
	Name: anthropic.String("..."),
	Point: anthropic.Point{
		X: 0,
		Y: anthropic.Int(1),
	},
	Origin: anthropic.Origin{},
}
```

Here `X` goes out as `0`, `Y` as `1`, and `Origin` not at all. Any non-required field you skip is not serialized either.

The SDK will not stop you from forgetting a required body or query field. Leave `Model` off a `MessageNewParams` and the key is simply missing, since it is a string enum. Leave off `MaxTokens` and the request carries `0`, which the API can accept and answer with no output.

One last distinction: an empty `Origin` is absent, which differs from JSON `null`. When you mean `null`, say so with `param.Null[string]()` for an optional string or `param.NullStruct[Point]()` for a struct.